A loan officer at a credit union runs video appointments through a web app with a homemade lobby. She clicks Admit for a member who has just opened the link, and nothing happens: the member stays in the lobby while she sits alone in the call.

The Zoom Video SDK web troubleshooting guide in the partner-built Zoom plugin (anthropics/knowledge-work-plugins) lists this among its custom waiting room pitfalls, which it says came up in production-style transfers from a waiting room to a main session. The pitfall is titled "Command channel transfer message is 'missed'", and its symptom is "Admit clicked, but customer does not transfer." The command channel is what carries the transfer message to the customer. The guide's cause is that this channel does not replay history, and its fix is to keep transfer state on the backend so the customer can fetch the details after join.